**The `events/*` primitive versus MCP resource subscriptions**

`events/*` is a new primitive in the Model Context Protocol (MCP), introduced by the Events extension in SEP-3415 (created 2026-10-05, Final). It stands parallel to resource subscriptions and does not extend them. Resources are content-addressed, meaning a URI maps to a representation, and they have no parameters or cursors. Adding filter arguments, replay and three delivery modes to them would distort that model more than a parallel primitive costs. Whether resource subscriptions get folded into events later remains an open question.